**Q: Our Claude Code allowlist has `{ "serverName": "github" }`, so only the real GitHub MCP server can run under it. Good enough?**

That entry doesn't guarantee it. A `serverName` entry matches only the label a user assigns, and a user can name any server `github`. For that reason `serverName` is not a security control in either `allowedMcpServers` or `deniedMcpServers`. For claude.ai connectors, the entry matches the display name, which can change.

To limit which servers can run, use `serverCommand` entries for stdio servers and `serverUrl` entries for remote ones, in a managed allowlist:

```json
{
  "allowedMcpServers": [
    { "serverUrl": "https://mcp.example.com/*" },
    { "serverCommand": ["npx", "-y", "@modelcontextprotocol/server-filesystem", "."] }
  ],
  "allowManagedMcpServersOnly": true
}
```

Put both keys in a managed settings source.